**Agents in my self-hosted Claude Managed Agents pods on GKE can't look up any hostnames. Where do I start?**

Check the top-level `gke` setting in the values file for the `cma-sandboxes` Helm chart (Managed Agents is in beta). It has to match your cluster's DNS:

- Cloud DNS, whether or not NodeLocal DNSCache is on: `gke: {dns: cloudDns}`. Autopilot clusters belong here.
- kube-dns plus NodeLocal DNSCache: `gke: {dns: nodeLocalCache, kubeDnsUpstreamIP: <address>}`. New Standard clusters have this by default.
- kube-dns with no cache: leave the setting out.

Your symptom is what happens on a new Standard cluster with the default setup when `gke` is missing. The install goes through, yet the sandboxes can't resolve hostnames.